Standard-tier resizing, which applies to Claude models other than Claude 4.7 and later, turns both 1920x1080 and 3840x2160 px images into 1456x819 px at 1,560 visual tokens (28×28-pixel patches). A 2000x1500 px image becomes 1269x952 px at 1,564 tokens. The high-resolution tier of Claude 4.7 and later leaves 1920x1080 untouched at 2,691 tokens and 2000x1500 untouched at 3,888 tokens. Of these three sizes, only 3840x2160 is downsized there, to 2576x1449 px at 4,784 tokens.